A supervising analyst once received a peer table that listed rival companies but gave no way to see where the middle or the extremes of the group sat. The initiating-coverage skill in Anthropic's anthropics/financial-services repository (equity-research plugin) has a check for this gap. For Table 5, Comparable Companies, Task 5 (Report Assembly) tells Claude to open `[Company]_Financial_Model_[Date].xlsx`, read the `Comparable Companies` tab that Task 3 added, and extract the full table with company names as row headers. A step marked CRITICAL follows. Claude must verify that five statistical summary rows appear at the bottom: Maximum, 75th Percentile, Median, 25th Percentile and Minimum. If the statistical summary is missing, the instruction is to report an ERROR.